**Returned thinking across clouds**

A team that calls a Claude model with preserved thinking through a cloud provider still needs to consider whether its returned thinking blocks match the content before them. Microsoft Foundry, Claude Platform on AWS, Amazon Bedrock including bedrock-runtime, and both the Google managed and Anthropic managed forms of Claude Models on Google Cloud all list the feature as stable, as does the Claude API itself. The feature in question is prefix checks on thinking blocks.